An incident responder at a logistics firm on Claude Enterprise investigates alerts by lining up events from many systems. Claude use is missing from his timeline, so he asks employees what they did.

Two integrations built on the Claude Compliance API address detection and investigation. Above Security brings claude.ai chats and Claude Code, Cowork and remote Cowork sessions into its AI-powered insider risk platform. It is read-only and privacy-preserving, and gives security teams evidence-grounded, automated investigations of how people use Claude. Artemis Security ingests Compliance API data to detect and investigate malicious behavior, correlating Claude activity with the rest of the environment.

Artemis matches his wish for a combined timeline, and Above Security matches a focus on insider risk. Each has a setup guide. First, the Primary Owner, the only role that can, enables the Compliance API, and an access key is created.